No beta features are enabled for an on-call incident bot running on Claude Sonnet 5.5. Its own code replaces old turns with a summary and keeps the last ten, and the first request after each swap fails.

The kept turns still hold `thinking` blocks whose earlier conversation has changed, which preserved thinking on the Claude API treats as a mismatch. This is a tier 3 (recurring) break. Without the `compact-2026-09-04` beta (on-demand compaction), tier 3 causes have no append-only client-side form.

Two options remain: send `drop_block` from the swap onward, so that mismatched thinking is dropped and the request does not fail, or strip the thinking from the kept turns. Dropping has a cost, because dropped blocks aren't billed but re-creating the reasoning can increase output tokens. The recommended shape is simple compaction, done synchronously.